"Unrecognized values" and "late activities" name the two checks for an existing integration that ingests the whole Compliance API Activity Feed and wants Security posture activities handled correctly. The first concerns the handler: it passes through any `type` or field value it does not recognize. The second concerns the schedule: asking only for newer activities misses one that becomes queryable late, so the integration adds a re-read of the last 4 hours on every run and a re-read of 15 days once a day.